**Q: I'm estimating token spend for a research bot on the Claude API. Answers from the web search tool come with lots of quoted snippets and links. Am I paying output tokens for all of those?**

Not for those citation fields. Each web search citation, a `web_search_result_location` object attached to a `text` block, includes `cited_text`, `title` and `url`. None of these three is counted in token usage, on either the input or the output side. You can leave the snippets, page titles and links out of your token estimate.

Do budget for the searches themselves, since web search usage is charged in addition to tokens. The response reports the count in `usage.server_tool_use.web_search_requests`.